**Are file checks in Inference hooks generally available, or still beta?**

They are still beta. File checks are the part of Inference hooks that covers uploaded files, and in the setup flow the step is labeled **Turn on file checks (beta)**. Inference hooks send what you choose to check to an AI security server that you pick, and hold each item for an allow or deny verdict before Claude processes it. Prompts and tool calls are checked by default.

The beta has the same access limits as the rest of Inference hooks: only Claude Enterprise organizations can use it, and configuring it takes the `organization:manage` permission, which Owners and Primary owners hold and Admins don't. Failed file checks also count toward the same circuit breaker as failed prompt and tool call checks.